Andre's team reaches Claude through Google Cloud from a Python service, and their integration tests replay recorded HTTP requests. He is about to upgrade the Anthropic Python SDK from 1.15.0 and wants to know whether the recordings will still match.

He should expect to refresh them. In version 1.16.0 of the Anthropic Python SDK, released on 2026-10-20, the Google Cloud integration switched to the v1 endpoints. The same release added the organization endpoint to the Google Cloud integration. After moving to 1.16.0 or later, Andre should re-record his fixtures against the v1 endpoints and check anything else that matches on request URLs. If the team wants the organization endpoint, 1.16.0 is the minimum version.